**Q: Before I sit down to link my health records to Claude with HealthEx, what should I have ready? And how long will it take?**

Plan on a few minutes, and gather three things: your phone, a valid US government ID, and the logins for your health portals. After you click get started, the HealthEx connector setup begins with identity verification through the Verify with CLEAR button. You'll typically enter a phone number and email address, take a selfie, and photograph both the front and back of your ID. CLEAR moves you from the desktop to your phone using a text code or QR code. When you finish on the phone, you're automatically returned to the HealthEx connector setup on the desktop.